**What's the one multiplier for cached input on the Claude API? I need a single number for my cost model.**

No single number exists. The cache-read rate, the price of input tokens served from the prompt cache, is a small fraction of the base input price, and that fraction differs by model. A multiplier copied from one model can misstate the savings on another. Find the rate for the model you actually run on Anthropic's current Pricing page, and give each model its own entry if your workload uses several. To estimate the most caching could save, take your spend on input that is shared and byte-stable across requests and re-bill it at that model's read rate. Payload unique to each request can never be cached, so leave it out.